**Q: I'm reading an old Claude 3-era project, and one API message has the assistant role with text the developer wrote. Isn't the assistant side supposed to come only from Claude?**

That pattern was pre-filling. According to the evaluation in the Claude Cookbook's Retrieval Augmented Generation (RAG) guide, published July 2, 2024 and written for Claude 3-era models, Claude's response could be pre-filled by supplying the `content` parameter in a message with the assistant role.

So the developer of your project put their own text in the `content` of an assistant-role message in order to pre-fill Claude's reply. Keep the date in mind when you reuse the code: this describes how the Claude API worked for Claude 3-era models when the guide was published.